An old marketing-copy generator still calls Claude the way it did when it was first written. Its owner has seen deprecation notices over the years and ignored them because everything kept working on version 0.x of the `anthropic` Python SDK.

That code needs attention before moving to 1.x, because the `anthropic` Python SDK 1.x removed long-deprecated API surface that 0.x still carried. The Text Completions API is one example. Searching the project for these strings finds code that depends on it:

```bash
rg -n -F -e completions.create -e HUMAN_PROMPT -e AI_PROMPT -e max_tokens_to_sample
```

The `LegacyAPIResponse` class is also gone, so imports and annotations that name it need edits. The SDK repository's `MIGRATION.md` holds the authoritative change list to compare the search results against.